Rafael, the chief technology officer of a furniture retailer, reviews every architecture proposal before work starts. One of his teams is drafting an inventory service with Claude, and he asks what kind of document will land on his desk.

The team is using the Engineering plugin from Anthropic's knowledge-work-plugins repository, whose system-design skill specifies its output. It tells Claude to produce clear, structured design documents that contain diagrams, explicit assumptions and trade-off analysis. The diagrams may be ASCII, meaning drawn with text characters, or they may be described in words.

One further instruction is unconditional: "Always identify what you'd revisit as the system grows." Rafael can therefore check the proposal for four things. He looks for a diagram, a stated set of assumptions, an analysis of trade-offs, and the decisions marked for another look as the inventory service grows.